Graceful shutdown looks different for the two kinds of worker that execute tools in a self-hosted Claude Managed Agents environment. Send SIGTERM or SIGINT to `ant beta:worker poll` and the CLI finishes draining its in-flight work before a clean exit. A worker written with the TypeScript SDK is wired by your own code, which listens for both signals and aborts a controller:

```typescript
const ctrl = new AbortController();
process.once("SIGTERM", () => ctrl.abort());
process.once("SIGINT", () => ctrl.abort());
```

The link to the worker is `signal: ctrl.signal`, passed as the `signal` option of `new EnvironmentWorker({...})`.